At a manufacturing company, internet access runs through a corporate proxy. The network administrator adds the proxy address to the Claude Desktop configuration served from his bootstrap URL, and nothing changes on the desktops.

He chose the right kind of setting but the wrong delivery route. Claude Desktop v1.44121.1 (2026-09-02) added two string keys: `egressProxyUrl`, the proxy server URL, and `egressProxyPacUrl`, the URL of a proxy auto-config (PAC) file. Both are read only from device management (MDM) or a local configuration file. A value served by a bootstrap URL is not applied.

He can deploy the keys by those names through a plist or the registry. In a local JSON configuration file, they belong under `workspace`:

```json
{
  "workspace": {
    "egressProxyUrl": "<string>",
    "egressProxyPacUrl": "<string>"
  }
}
```